**Q: I take it all the research connectors in Claude for Legal need a subscription?**

Not all. CourtListener, which provides federal dockets and opinions, is public with an optional API key. In Anthropic's Claude for Legal it serves the `legal-clinic`, `ip-legal`, `litigation-legal` and `law-student` plugins. Three other research connectors do each need a customer subscription, meaning your own account and API key. Trellis supplies state court dockets and motions to `litigation-legal`. Descrybe offers case law research and summarization for `legal-clinic`, `ip-legal` and `law-student`. Solve Intelligence covers patent drafting and prosecution for `corporate-legal` and `ip-legal`.